**Which no-quality-loss saving to try first on Claude**

With time for only one cost fix and no appetite for worse output, a Claude API developer should look at the levers Anthropic calls free wins, meaning those that reduce spend and leave quality alone. Trimming unneeded tokens, auditing the prompt and batching work that can wait all qualify. One member of the group outranks the rest: prompt caching. Anthropic's guide to optimizing for cost and intelligence lists it as the largest free win, and in Anthropic's measurements it was usually the largest lever.